An audiovisual installer, Piotr, sets up conference room PCs that run a custom Zoom app. Some rooms report trouble with cameras, sound hardware, recordings or backgrounds, each as a bare number.

The Zoom plugin in `anthropics/knowledge-work-plugins` lists the matching Windows Meeting SDK codes. For recording, `SDKERR_NORECORDINGINPROCESS` (9) means no recording is in progress, `SDKERR_TRANSCODER_NOFOUND` (10) means the transcoder module is not found, and `SDKERR_NEED_USER_CONFIRM_RECORD_DISCLAIMER` (28) means the recording disclaimer needs to be processed.

For devices, `SDKERR_NO_AUDIODEVICE_ISFOUND` (16) says no audio device is found, and `SDKERR_NO_VIDEODEVICE_ISFOUND` (17) says the same of a video device. `SDKERR_VIDEO_NOTREADY` (11) is a separate case, in which the video service is not ready. A PC returning `SDKERR_HARDWARE_NOT_MEET_FOR_VB` (27) doesn't meet the minimum requirements for virtual background.